Before acting on an analysis, a reader should know its caveats. The write-up should also show the evidence supporting each key finding, the potential impact of each limitation on the conclusions, the reason each assumption is reasonable, and a commented copy of all the SQL queries that were used. Anthropic's Data Analyst plugin requests these items in the analysis documentation template of its `/validate-data` skill, which is meant for every non-trivial analysis.